To make a Kubernetes deployment of self-hosted Claude Managed Agents delete idle sessions' `/workspace` files again after a rollback, first copy anything that you want to keep. Open the sandbox values files of whichever release is running and restore the idle limits that you recorded before turning cleanup off. An edit takes effect when you run `helm upgrade` on the sandbox chart, from the running release's archive, for each environment. The key that holds the limit in those files is `dispatcher.retentionDays`.